A technical writer builds a Claude Code mod for drafting changelog entries and gives its text field twenty rows. When she opens it, the field is shorter than that, and she worries that long entries will be out of reach. This is how a multi-line `Input` element (one with `rows` of 2 or more) is sized. It occupies the number of rows she sets, but never more than the height of the pane or band that contains it. A pane is a sidebar beside the transcript in a wide fullscreen terminal, or a framed region above the prompt otherwise. Text that exceeds the visible rows scrolls inside the field while it has focus. The rows are drawn in the terminal and the Desktop app on Claude Code v2.1.301 or later; earlier versions and the VS Code extension show one line.